# Worked Example: A Customer Page for Zoom Cobrowse Support

The Cobrowse get-started guide in the partner-built Zoom plugin for Claude (anthropics/knowledge-work-plugins) gives a complete customer page for the Zoom Cobrowse SDK. The excerpt below leaves out the SDK loader and the PIN display.

The button begins disabled:

```html
<button id="cobrowse-btn" disabled>Loading...</button>
```

The settings turn on drawing for both roles and mask chosen fields. The selector `.sensitive-field` is a sample value.

```javascript
let sessionRef = null;

const settings = {
  allowAgentAnnotation: true,
  allowCustomerAnnotation: true,
  piiMask: {
    maskType: "custom_input",
    maskCssSelectors: ".sensitive-field"
  }
};

ZoomCobrowseSDK.init(settings, function({ success, session, error }) {
  if (success) {
    sessionRef = session;
    document.getElementById("cobrowse-btn").disabled = false;
    document.getElementById("cobrowse-btn").innerText = "Start Support Session";
  } else {
    console.error("SDK init failed:", error);
  }
});
```

`session` is available only when the callback reports `success`, so that branch saves it in `sessionRef` and relabels the button "Start Support Session". On failure the code logs `error`, which describes the problem, and the button stays disabled.

The click handler then requests a JSON Web Token (JWT) from the developer's token service. It POSTs JSON with `role: 1` for the customer, a `userId` and a `userName`, reads `token` from the response and starts the session. A try/catch wraps both steps.

```javascript
document.getElementById("cobrowse-btn").addEventListener("click", async () => {
  try {
    const response = await fetch("https://YOUR_TOKEN_SERVICE_BASE_URL", {
      method: "POST",
      headers: { "Content-Type": "application/json" },
      body: JSON.stringify({
        role: 1,
        userId: "customer_" + Date.now(),
        userName: "Customer"
      })
    });
    const { token } = await response.json();
    sessionRef.start({ sdkToken: token });
  } catch (error) {
    console.error("Failed to start session:", error);
  }
});
```

Because `sessionRef` is declared outside the `init` callback, the click handler can reach the session object.